Starting a VS Code chat requires a trusted folder as of Claude Code 2.1.341, even when the folder is the user's home folder. A worktree of another repository that hasn't been trusted, a submodule for example, leads Claude to ask before using it. Background sessions and demo mode (`IS_DEMO`) ask for folder trust as well. To skip that last prompt, a user edits `~/.claude.json`, writes any Windows path with `/`, and sets `projects["<path>"].hasTrustDialogAccepted` to `true`.